A backend developer has defined a `code-reviewer` subagent in Claude Code. To use it she opens a session, asks Claude to delegate, and leaves the terminal occupied. She would rather have that reviewer run the whole job unattended.

Combining `--agent` with `--bg` makes a subagent she has defined the main agent of a background session:

```bash
claude --agent code-reviewer --bg "address review comments on PR 1234"
```

A background session is a full conversation that runs without a terminal attached and shows up in agent view (`claude agents`, in research preview).

A mistyped name is easy to miss. If the name matches none of her subagents, the launch fails: Claude Code prints a `no agent named` warning yet still reports the session as backgrounded. The session then exits immediately with an `--agent '<name>' not found` error.